One hour is how long an access token for the Zoom Mail REST API lasts in the example from the partner-built Zoom plugin for Claude. To obtain it, an app sends `grant_type=client_credentials` as an `application/x-www-form-urlencoded` body in a POST to `https://zoom.us/oauth/token`. The client ID and secret are joined with a colon, base64 encoded and placed in a Basic header, shown below, and the token is read from the response's `access_token` field. The plugin's Zoom Mail reference labels this flow Server-to-Server OAuth.

```javascript
'Authorization': 'Basic ' + btoa(`${clientId}:${clientSecret}`)
```